Where does the certificate authority (CA) certificate of a TLS-intercepting forward proxy end up in a rebuilt `tunnel-gateway` or `tunnel-client` image? For a Claude Enterprise MCP tunnel, it lands in `/etc/ssl/certs/`, keeps the name `forward-proxy-ca.crt`, and has mode 644. The base image is supplied at build time. The file that does this is the `Dockerfile`, created in the directory that holds the certificate:

```dockerfile
# check=skip=InvalidDefaultArgInFrom
ARG IMAGE
FROM ${IMAGE}
COPY --chmod=644 forward-proxy-ca.crt /etc/ssl/certs/forward-proxy-ca.crt
```